**Q: This is driving me a bit crazy. I'm on the company VPN, I can hit our MCP server fine from my laptop, and Claude still won't connect to it as a custom connector. What am I missing?**

Your laptop's access doesn't carry over to Claude. For a custom connector, Claude contacts the remote MCP (Model Context Protocol) server from Anthropic's cloud infrastructure. The server must be reachable over the public internet from Anthropic's IP ranges, unless your organization connects it through an MCP tunnel.

Without a tunnel, a server that sits on a private corporate network, behind a VPN, or behind a firewall that blocks the traffic won't connect, even when you can reach it yourself. MCP tunnels are an Enterprise plan option and aren't available to HIPAA-ready organizations.